The Client-side fallback reference is where Anthropic lists, for each SDK, which streamed refusals get retried on Claude Haiku 5.5. Client-side fallback is a retry that the SDK makes on another model after a safety classifier stops a response, and it adds the second model's events to the stream that's already open. With Claude Haiku 5.5, the retry covers only some of the refusals that occur in a stream. The list is organized by SDK, so the entry to read is the one for the SDK that the app uses.